# Briefing: number formatting with formatValue

**Subject.** `formatValue(value, format)` is the number-formatting helper in the `/build-dashboard` skill, which belongs to the data plugin in Anthropic's knowledge-work-plugins repository and produces HTML dashboards with Chart.js charts.

```javascript
function formatValue(value, format) {
    switch (format) {
        case 'currency':
            if (value >= 1e6) return `$${(value / 1e6).toFixed(1)}M`;
            if (value >= 1e3) return `$${(value / 1e3).toFixed(1)}K`;
            return `$${value.toFixed(0)}`;
        case 'percent':
            return `${value.toFixed(1)}%`;
        case 'number':
            if (value >= 1e6) return `${(value / 1e6).toFixed(1)}M`;
            if (value >= 1e3) return `${(value / 1e3).toFixed(1)}K`;
            return value.toLocaleString();
        default:
            return value.toString();
    }
}
```

**Rules.** Currency and plain numbers share two thresholds: `M` from 1e6 upward and `K` from 1e3 upward, each with one decimal. Below a thousand they differ, since currency uses `toFixed(0)` and numbers use `toLocaleString()`. Every currency result begins with `$`. A percentage gets one decimal and a `%` sign and is never abbreviated. An unrecognized format name falls through to `value.toString()`.

**Use in bar charts.** The skill's `createBarChart(canvasId, labels, data, options = {})` applies the helper to tick labels on one axis only, the axis that carries the values, and draws grid lines on that axis alone. Which axis that is depends on the `isHorizontal` flag, which is set when `options.horizontal` is set or when there are more than 8 labels. A horizontal chart uses `indexAxis` `'y'` and formats the x ticks, and a vertical chart uses `'x'` and formats the y ticks. For tooltips, the function passes `context.parsed[isHorizontal ? 'x' : 'y']` to the helper.